# Decision guide: update, list versions, or archive a Managed Agents agent

An agent in Claude Managed Agents (beta, header `managed-agents-2026-04-01`) is a versioned configuration that sessions reference by ID. Three lifecycle operations cover different needs.

**You want the agent to behave differently.** Update it. A changed configuration gets a new version. Remember that other agents which name this one in a `predefined_agents` list, under `subagents` or `workflows` in their `multiagent` block, are left untouched. They delegate to the version they already reference until you update each of them to point at the new one.

**You want to relabel the agent.** Update its `metadata`. Send just the keys that should change, since unmentioned keys are kept, and give a key the value `null` to drop it.

**You want to see how the agent evolved.** List its versions. The result is the whole history, paginated, and the SDK can retrieve each page for you:

```python
for version in client.beta.agents.versions.list(agent.id):
    print(version.version, version.updated_at.isoformat())
```

**You want to stop new work from starting on the agent.** Archive it. The agent becomes read-only, new sessions can't reference it, and sessions already running carry on. There is no way to reverse the operation, so archiving is a poor fit for a temporary pause.

```python
archived = client.beta.agents.archive(agent.id)

print(f"Archived at: {archived.archived_at.isoformat()}")
```

The response records the time of archiving in `archived_at`. Java and PHP spell the field `archivedAt`, while C# and Go spell it `ArchivedAt`. Make any last edits beforehand, because the API rejects updates to an archived agent.